### Model support for linked billing

**Asked tersely:** Linked billing on Claude Platform. Newest models only, or older ones too?

**Answer:** Older ones work as well. Linked billing, a beta feature on the Claude API, supports these model IDs:

- Fable: `claude-fable-5-2`, `claude-fable-5-1`, `claude-fable-5`
- Mythos: `claude-mythos-5-2`, `claude-mythos-5-1`, `claude-mythos-5`, `claude-mythos-preview`
- Opus: `claude-opus-5-6`, `claude-opus-5-5`, `claude-opus-5`, `claude-opus-4-8`, `claude-opus-4-7`, `claude-opus-4-6`, `claude-opus-4-5-20251101`
- Sonnet: `claude-sonnet-5-6`, `claude-sonnet-5-5`, `claude-sonnet-5`, `claude-sonnet-4-6`
- Haiku: `claude-haiku-5-5`, `claude-haiku-4-5-20251001`

That makes 20 IDs. Two of them, `claude-opus-4-5-20251101` and `claude-haiku-4-5-20251001`, end in a date, so copy those exactly. Any request that sends `billing_policy` also needs the beta header `user-profiles-billing-2026-10-01`.